A support engineer at an observability vendor, Céline, is helping a customer whose Anthropic trace deliveries fail. She asks the customer to paste the full response that the collector sent back, assuming it is stored with the error.

It isn't there. The `anthropic_telemetry_destination` data source in Anthropic's Terraform provider exposes `delivery_health.traces.last_error`, a message that describes the most recent failed delivery to the OpenTelemetry destination. That message never contains the endpoint's response body, a header value, a network address or TLS details. The customer will see something like `HTTP error (status 503)` or `TLS failure` instead.

For the next step, Céline can point the customer to the OpenTelemetry export guide, which explains the likely cause of each error.